A process that is shutting down doesn't have to contact the Claude Messages API to close tool calls still marked `running`. It can update its stored `messages` and exit, and the change applies whenever that conversation is next sent. A live conversation is handled differently: to drop a single call and carry on, the application includes the closing block in the following request. In both situations, that block is the `failed` result used with async tools.